**Three limits on an environment variable credential**

Environment variable credentials, the vault secrets that sandbox code sees as a placeholder in Claude Managed Agents (beta), are bounded by three things:

1. the hosts the credential allows
2. the credential's injection location
3. the allowed hosts of the environment

None of these stands in for another. Tightening the third one, for instance, does not stop the agent from using the credential on a host that you allowed.